A `workflow_run.phase_ended` event closes each phase that starts in a dynamic workflow run, and Claude Managed Agents (beta) promises this. If the run ends with a phase still open, that phase's end event is sent ahead of the run's `workflow_run.status_ended`. Archiving changes how you receive them: once the session is archived, the stream delivers neither of the two events, so list the session's events to read them.